**Worked example: a drill-me session with the case-brief skill**

Suppose a law student whose learning style is drill-me runs `/law-student:case-brief`, from the law-student plugin in anthropics/claude-for-legal, with the citation of an assigned case. A case name or pasted case text would also work as the argument. The goal is a brief in the format the student will really use in their outline.

1. The skill has Claude open with the holding: "You've read this case. What's the holding? One sentence." If the student cannot answer, they are told to read the case again, since a brief aids memory and does not replace reading.
2. Once the holding is stated, Claude provides the blank template and asks the student for facts, issue, reasoning and rule, one after another.
3. The student lists every fact in the opinion. The default template limits facts to those the court relied on, in two to four sentences, so Claude asks, "What were the key facts the court actually relied on?"
4. The student's issue sprawls. Claude asks, "What's the narrow issue vs. the broader question?" The template wants the issue as a yes/no question and the holding as one sentence giving yes/no plus the rule.
5. The student misstates the holding. Claude flags it: "You said the holding is X. The court's actual language is closer to Y. Which one is the rule you'll carry into your outline?"
6. The student finishes procedural posture in one sentence, reasoning ("where the law is") in three to five, and the rule as the portable takeaway.

Asking what the student got from reading, supplying the template, probing thin sections and flagging errors happen in every mode of the skill.